Yuki, a data analyst, signs in to Microsoft Foundry from Claude Desktop on 3P by entering a device code, and Entra ID rejects her even though her laptop is company-managed. Her administrator wonders whether a browser sign-in would pass.

Device-based Conditional Access policies evaluate a device identity claim, and the three sign-in flows differ in whether they carry it:

* **Device code**: never carries the claim, which explains Yuki's rejection.
* **Browser**: carries it only when the browser is integrated with device identity. Examples are Microsoft Edge signed in with the work account on an Entra-joined Windows device, or a macOS browser with Microsoft's Enterprise SSO integration deployed.
* **OS identity broker**: the operating system's built-in Microsoft sign-in component always carries it.

On Windows or macOS with a commercial or Microsoft 365 GCC tenant, the administrator can set `inferenceFoundryAuthFlow` to `broker`.